On a university lab's Slack, a channel shows a Claude setting that nobody remembers choosing. Dr. Okafor, who maintains the lab's scripts, wants to find out whether the value was put on that channel or came from somewhere above it.

The beta Claude Tag API answers with `BetaClaudeTagSettingSource`, which names the settings level a value comes from. It is a union of types. Three of them are `BetaClaudeTagSlackChannelSettingSource`, `BetaClaudeTagSlackWorkspaceSettingSource` and `BetaClaudeTagSlackParentChannelSettingSource`, and the union has three more besides these.

By checking which type accompanies the value, Dr. Okafor can see which level supplied it. His code should not assume that only these three named types occur: three others already exist, and more types can be added.